Between showings, a real estate agent on an individual Claude plan asks the Claude app on his iPhone for three things: a lunch spot nearby, a free hour on Thursday, and "lockbox batteries" added to his errands list. He is curious what each request draws on.

Claude for iOS accesses only the data necessary for each specific request. The lunch question uses his current location, which Claude accesses only when it is relevant to what he asked. The Thursday question uses calendar event details, which Claude reads to check availability and to create or modify events. The errand uses his existing Reminders lists and items, so Claude can add or manage tasks.

Some limits apply. Members of Team or Enterprise plans can't access the location tool at this time, editing an event depends on owning it, and Claude cannot create or edit reminder lists themselves.